**Can I treat a Compliance API session transcript as a full replay?**

*I'd like to step through a Cowork session exactly as it unfolded.*

No, and the gaps depend on the session type. Both kinds carry user prompts, assistant responses, and tool calls and results, but neither includes thinking blocks.

For a local session (one on a user's machine), the transcript shows what Claude was asked to do and what it returned, which isn't the same as what occurred on the device. For a remote session (one in the cloud), some messages that Claude received are left out, and a message with the `user` role didn't necessarily come from a person. Label your viewer as a partial record rather than a replay.